Claude Code hooks used as approval gates, meaning scripts that run before Claude acts and can allow, ask, or block, are measured with two indicators. The leading indicator is the time spent waiting on each approval gate. The lagging indicator is the number of gate violations that reach production, compared before and after the hooks were introduced, with the figures drawn from the incident tracker.